**Briefing: the Bigdata.com plugin in the Claude plugin marketplace**

Bigdata.com is the name of a plugin listed in the Claude plugin marketplace on claude.com, at the address https://claude.com/marketplace/plugins/bigdata-com. Its listing summarizes the plugin in a single sentence: "Official Bigdata.com plugin providing financial research, analytics, and intelligence tools powered by Bigdata MCP."

That sentence makes three claims. The first concerns status: the plugin is presented as the official one for Bigdata.com. The second concerns function, since the listing names three kinds of tools that the plugin provides, namely financial research tools, analytics tools and intelligence tools. The third concerns what drives those tools, and the listing names Bigdata MCP as the thing that powers them.

All three points are the listing's own description of the plugin, and they should be attributed to it when repeated. Alongside the description, the marketplace page shows an install count, which read 1,872 when the page was recorded, and a "View source" link under the label "Plugin source."